An astronomy club's observing-night planner uses the Claude API, and its eval results file shows a summary score far above last week's. The developer had changed one sentence of the prompt and raised the repeats per case from two to three.

An aggregate field should not be trusted as the number to report. Two mixups produce phantom breakthroughs: a sum taken where a mean was intended, and a per-rep figure confused with a per-case one. A sum grows as rows are added, so extra reps alone could inflate it.

She recomputes the headline from the per-case `grade` values. In Python, with made-up values:

```python
grades = [1, 0, 1, 1, 0]  # one grade per case
headline = sum(grades) / len(grades)
print(headline)  # 0.6
```

The recomputed figure is the one she reports, and a mismatch with the summary field points to the aggregation code.